# Handover note: the unfinished channel setup in Claude Tag

You are taking over a ticket about the Claude Tag API, which is in beta and limited to Claude Enterprise organizations. The Set Up Slack Channel request for the support team's channel returns `404`, and the response has no `error.details.error_code`.

**Order of work.** Because the request sets up a channel, the conditions in Slack come first. The request confirms four of them and returns `404` when one fails.

- *The channel is in the workspace:* confirmed.
- *The channel isn't archived:* confirmed.
- *The channel is visible to Claude's Slack app:* not checked yet.
- *The workspace has the app installed:* not checked yet. We own this workspace through a Slack Enterprise Grid, so the app must be installed on the Grid.

**If all four hold.** List workspaces with no filter, using exactly the key and headers of the failed request. That call names no resource, so its status separates an ID problem from an access problem.

- `200`: access works, and an ID in the path, body or query of the setup request needs correcting.
- `404`: the header `anthropic-beta: experimental-claude-tag-2026-10-21` is missing, or the API isn't enabled for our organization.
- Anything else: fix that error before returning to the setup.

**If the list returns `200`.** Three kinds of ID produce a `404`. One names something that wasn't found. Another names something that isn't our organization's. The third is the ID of an Enterprise Grid workspace that isn't set up yet. The third kind deserves attention on this ticket, since the workspace is part of a Grid and nobody has confirmed that it was set up.